**Choosing how Claude phrases a tool search**

Should the model hunt for tools with a pattern like `"get_.*_data"`, or with an ordinary phrase describing what it needs? On Claude Platform that choice is made through the `type` of the tool search tool, the feature that finds and loads tool definitions on demand. Pattern-based searching corresponds to `tool_search_tool_regex_20251119`. Searching in natural language corresponds to `tool_search_tool_bm25_20251119`. Either string works with Claude 4.5 and later models, so the model version does not force one variant over the other.